**How literally should stakeholder feedback be copied into a grading rubric?** I'm collecting comments on our Claude app's answers and pasting them in word for word as eval criteria.

Translate each comment into the principle behind it before it becomes a criterion. Take the remark "it shouldn't cite Wikipedia." Pasted literally, it hard-codes one domain: an answer that avoids Wikipedia but leans on some other weak site would pass. What the person cares about is source quality, so the criterion to write is "cites credible sources." That wording covers the case they noticed along with the similar ones they didn't happen to name. For every comment you collect, ask what general quality it points at, and put that quality in the rubric that the judge reads.